**Q: Zoom RTMS signaling: how do I ask for events, and what comes back?**

A: Send msg_type 5, `EVENT_SUBSCRIPTION`, from client to server on the signaling WebSocket, which is the control-plane connection of RTMS. The manual WebSocket example in the partner-built Zoom plugin (anthropics/knowledge-work-plugins) lists three notifications that travel from server to client on that socket. Message type 6, `EVENT_UPDATE`, is an event notification. Message type 8, `STREAM_STATE_UPDATE`, means the stream state changed, and 9, `SESSION_STATE_UPDATE`, means the session state changed. The example passes type 6 to an event handler and logs the other two:

```javascript
case 6:  // EVENT_UPDATE
  handleEventUpdate(msg, streamId);
  break;
case 8:  // STREAM_STATE_UPDATE
  console.log('Stream state:', msg.state);
  break;
case 9:  // SESSION_STATE_UPDATE
  console.log('Session state:', msg.state);
  break;
```